# Ticket walkthrough: a 401 in Claude for Outlook on Vertex AI with `gcp_base_url`

**The report.** A user of Claude for Outlook, one of the Claude for M365 add-ins, signs in with Google and connects to Vertex AI on a deployment that sets `gcp_base_url`. His chat pane shows "Your organization's Vertex gateway didn't allow this request (HTTP 401)." He asks whether he should sign out, as the error suggests.

**Reading the rest of the message.** On this connection, as on LLM gateway and Microsoft Foundry connections, the error continues by saying to try again and to contact the administrator. In Outlook, a sentence about which models Outlook needs can appear in place of the try-again sentence. The sign-out suggestion is added where a fresh sign-in can bring a new token or key, which covers Google sign-in and Microsoft Entra ID.

**The technician's first reply.** She asks him to stay signed in. His saved Outlook conversations would be deleted by logging out, and a logout fixes nothing while the connection details and the sign-in remain the same. The token, group, app-assignment and configuration checks come first.

**What she finds.** The checks pass, the gateway's policy allows this user, and the 401 continues. That is one of the cases where logging out and signing in again helps, because the new sign-in gets a new Google token. She warns him about the conversations once more, and he signs out and back in.

**A related case she notes for the team.** Signing in again also helps when IT has issued a new token, key, or URL and a bootstrap endpoint can't apply it for the user. The same loss of saved Outlook conversations applies there.